**Timeline of an unanswered page in oncall-kit's webshop example**

This sequence follows the fictional on-call policy `examples/run1-webshop/ONCALL.md` in Anthropic's anthropics/oncall-kit repository. The teams and time limits were made up for that example.

**The finding is routed.** The routing tree assigns an owner to each failure class. For card-declines the owner is @risk-eng. CODEOWNERS had listed @payments-core, but threads showed @risk-eng responding, and the Interview phase settled the conflict on 2026-06-02 in favor of whoever actually responds.

**Within 2 min.** If the page call "succeeded" but no pager incident is visible, the policy takes the fallback path: an @-mention of @eng-escalation in #checkout-oncall, the same path used when no pager is reachable. Because @-mentions don't penetrate Do Not Disturb, the example accepts this knowingly as business-hours-grade coverage.

**At 15 min unacknowledged.** A page-severity finding escalates to @eng-escalation. An ack means a reply or 👀 from a person in the incident thread; bot posts are not counted. The escalation happens once and never loops.

**If the escalation is also unacknowledged.** The terminal step is an @here in #checkout-oncall prefixed `[UNACKED]`, with the rabbit-holes-eliminated list attached.

**At 30 min after a pager-ack with a silent thread.** While the condition persists, one in-thread nudge names the signal that is still firing. There is no second nudge and no re-page.

**If the signal clears and fires again.** That is a new paging decision. This case, the silent pager-ack and the missing pager incident are the three partial states, and each gets a line in `paging-log.md`.

**If Slack is down.** The out-of-band path, also decided 2026-06-02, is the pager's own incident notes plus the bridge line in the incident-response handbook.